**`deploymentOrganizationUuid` and data copies on MDM-managed devices**

`deploymentOrganizationUuid` is a managed configuration setting that an administrator compares across devices when data is missing after a copy of a user's Claude Desktop on third-party (3P) data. The check applies to devices that get their configuration from MDM. Two states pass: the old and new devices' managed configurations set the same value, or neither one sets it. Two different values fail the check, and so does a value set on only one device.